Not every request Claude Code sends carries command-generated HTTP headers. Model requests do, whether or not they are bound for your gateway, and Claude apps gateway requests such as sign-in do when a managed settings file or MDM policy configures the command. MCP, WebFetch, plugin marketplace, telemetry and other traffic leave the headers off. Redirects aren't followed by any request that includes them. These rules govern the headers printed by the command in the `customHeadersHelper` setting, available from Claude Code v2.1.341.